A lawyer who asks "does our AI policy cover this" or says "we want to start doing X — does the policy need updating" is using phrases intended to call up one particular skill. The same holds for "policy sweep" and "run the policy monitor", and for a recurring scheduled run. These are the stated triggers of policy-monitor, the skill in the ai-governance-legal plugin of Anthropic's claude-for-legal repository that looks for gaps between an AI policy and actual practice.